# Design note: team budgets from a `groups` claim in Claude Desktop gateway sign-in

**Goal.** Our LLM gateway should apply team-level budgets to Claude Desktop users who sign in through our OIDC identity provider. It needs a `groups` claim in the token.

**Where the claim comes from.** Claude Desktop can't supply it. The app forwards the provider's token unchanged and never adds, drops or edits claims. We therefore add `groups` on the provider's authorization server.

**What we get today.** Under the default scopes, `openid profile email offline_access`, the ID token holds `sub`, `email`, `name` and whatever the provider returns for `profile`. Before and after the change, we will base64-decode the middle segment of the `Authorization: Bearer` value at the gateway to see exactly which claims arrive.

**Requesting another scope.** If the claim depends on a non-default scope, we set `scopes` in `inferenceGatewayOidc`. Doing so affects silent token refresh, which requires `offline_access`:

| `scopes` | `bearerTokenType` | `offline_access` |
|---|---|---|
| Unset | — | Part of the default |
| Set | `"id_token"` (default) | Not added; we must list it |
| Set | `"access_token"` | Appended automatically unless `appendOfflineAccess` is `false` |

**Decision.** We keep the default `"id_token"` type and write `offline_access` into our `scopes` value. Omitting it would prompt users to sign in again whenever the ID token expires, commonly about one hour.

**If we later move to `"access_token"`.** On Entra ID, Okta or Auth0 we leave the automatic append enabled. If an authorization server answers `offline_access` with `invalid_scope`, we set `appendOfflineAccess` to `false` and list that provider's own refresh-token scope in `scopes`.